Tomasz, a technical writer who keeps his manuals as text files, has just added Claude to VS Code. He learns best by being shown around a tool while he is inside it, and flipping between the editor and web pages keeps breaking his concentration.

The Claude Code extension for VS Code has a guided tour that runs inside the editor. It starts from the Command Palette, which opens with a different shortcut on each platform:

- Mac: `Cmd+Shift+P`
- Windows and Linux: `Ctrl+Shift+P`

Tomasz works on Windows, so he presses `Ctrl+Shift+P` and runs the command **Claude Code: Open Walkthrough**. A colleague on a Mac would press `Cmd+Shift+P` and run that same command to get the tour.